`stop_details` is where a refused Claude Messages API response, with `type` equal to `"refusal"`, reports what a retry needs under the fallback credit beta (`fallback-credit-2026-07-01`). Its `fallback_credit_token` field is the value to pass in the retry's parameter of the same name, which lowers the cost on another model. Its `fallback_has_prefill_claim` field says whether the partial answer can be continued. Not all refusals carry a token, and a retry that lacks one can run server tools again and bill them a second time.